**Reading a successful response: what it does and doesn't prove on Claude Haiku 5.5**

With structured outputs, a developer gives the Claude API a JSON schema and Claude's output follows it. On Claude Haiku 5.5, as on other models numbered 5.5 or lower, a response that completes normally can still differ from what the developer expected. Two cases show how.

*A missing value.* Take a schema whose properties are listed as `notes`, `name`, `email`, `age`, with `"required": ["name", "email"]` and `"additionalProperties": false`. Suppose the input contains notes, and this comes back:

```json
{
  "name": "John Smith",
  "email": "john@example.com",
  "age": 35
}
```

Once Claude Haiku 5.5 began at `name`, the optional `notes` was out of reach. The request succeeded anyway.

*A changed letter.* An enum contains `"Conversation topic 3"`, and the output holds `"Conversation Topic 3"`, a string the enum doesn't have. Such differences typically affect the first letter of a word that follows a space. No error appears, and `stop_reason` has no special value.

Monitoring that waits for `schema_enforcement_failed` catches neither case, because Claude 5.5 and earlier models don't return that stop reason. Its absence is one of four ways their responses differ from those of later models. The skipped optional property and the enum capitalization are two more. The fourth concerns streaming: structured outputs arrive in smaller pieces than on later models.

Since the response status reveals neither mismatch, the defenses sit in the developer's own work: the schema's property order and `required` list, and a case-insensitive comparison of enum values.